**Q: Checking something before I read a report: if the Claude Security plugin suspects a bad option combination but can't trace it all the way, it's left out of the totals?**

A: That's right. The configuration interaction audit, stage 3 of the attack-surface-analysis skill in the Claude Security plugin for Claude Code, requires a trace for each finding. The trace runs from configuration load through normalization to the decision point that shows the effect. When it cannot be completed, the candidate is unproven and is kept out of every claim and every count. The candidate does not vanish, though: the audit lists it separately, together with what blocked the trace.